**Switching the Claude Code model for the current session only**

A model change made from inside a Claude Code session usually outlives that session, since in-session commands mostly store your selection. Choosing a model the ordinary way makes it the default for sessions you start later, much as a change in `/config` gets written to your settings files. When the switch should apply only to the session you are in, open the `/model` command and press the `s` key on the row of the model you want.